**Q: Is there a separate error block type for reporting bash tool failures to Claude, or some special endpoint?**

You use the same `tool_result` block that carries successful output. The bash tool on the Claude API is a client tool: your application runs the commands, so it also reports what went wrong. Whether a single command failed or the whole bash session broke, the block carries the call's `tool_use_id`, a message describing what occurred as `content`, and `"is_error": true`.

In Python, where `content` is the `tool_use` block from Claude's response and `message` is your description of the problem:

```python
tool_results.append(
    {
        "type": "tool_result",
        "tool_use_id": content.id,
        "content": message,
        "is_error": True,
    }
)
```

Return it in the next `user` message. The flag marks that tool call as failed.